# Questions from testing a Claude Platform OAuth billing connection locally

These answers cover the Claude Platform OAuth beta and `billing:attribution` connections, through which an app bills a customer's Claude organization for Claude API requests.

**Does my development callback need HTTPS?**
Not on `localhost`, `127.0.0.1`, or `[::1]`, where local-development URIs may use HTTP. Every other redirect URI needs HTTPS. No redirect URI may include a fragment.

**Why did my callback receive no error?**
One cause is an unregistered `redirect_uri`. `auth.claude.com` delivers errors to that address only if it matches a URI registered on the app, and otherwise the browser is not redirected.

**How long can I pause in the debugger?**
The `request_uri` from the pushed authorization request (PAR) endpoint is valid for 10 minutes, and the authorization code for 5. Both are single use.

**What does a refresh request contain?**
Post to `https://auth.claude.com/v1/oauth/token` with `grant_type` set to `refresh_token`, the `refresh_token` itself, and the client authentication parameters `client_id`, `client_assertion_type`, and `client_assertion`. Leave out `scope`, which a billing connection's refresh must not carry.

**Can I rerun that request from my shell history?**
Not with the same value. A refresh token works once, and the response supplies its replacement.

**Does refreshing keep my test connection's refresh token alive forever?**
No. The limit is up to 1 year from the code exchange however often you refresh, while each access token lasts up to 1 hour. If the response includes `refresh_token_expires_in` or `expires_in`, trust those values first.

**What should a test expect after the connection ends?**
Its tokens stop working, and the Claude API refuses requests billing that customer with `user_profile_billing_not_authorized`.